# Profile of a workflow: Deep Research on Dust

Deep Research is a type of workflow on Dust, the multiplayer AI platform where company teams build and manage agents. Claude orchestrates it. A Deep Research agent directs sub-agents, which are agents handed part of the work, across three kinds of source: data warehouses, the web and internal company sources. A run lasts ten minutes or more and ends in a single synthesized report.

Autonomous research was where Claude's difference showed most clearly, according to Anthropic's case study of Dust. As Claude's agentic capabilities improved, a single research task went from drawing on five sources to drawing on fourteen. The case study gives no version numbers, but CTO Stanislas Polu said of the newer releases: "The new Claude models didn't just answer the question; it proactively explored adjacent information and synthesized across sources." He added, "That behavior is exactly what enterprise agents need."

Running longer carried a trade-off, which was increased token consumption. Dust offset it by working with Anthropic's Applied AI team on prompt caching, a way to read repeated context from a cache. They settled on three tiers:

| Tier | Cache window |
|---|---|
| Globally shared instructions | One hour |
| Workspace context | Shorter window |
| Per-user context | Shorter window |

Deep research also figures in Dust's adoption. The case study names it, alongside workflow orchestration, among the use cases that helped Dust spread across teams and drove weekly active usage to an average of 70% across customer organizations.